**Security requirements for MCP completion**

Completion, the Model Context Protocol (MCP) feature that suggests values for prompt and resource template arguments, comes with four security requirements in the 2026-07-28 specification. Implementations MUST:

- Validate all completion inputs.
- Implement appropriate rate limiting.
- Control access to sensitive suggestions.
- Prevent completion-based information disclosure.

All four are mandatory requirements and apply to implementations of completion.